The `agent` and `environment_id` arguments of `client.beta.sessions.create` are where IDs copied from the Claude Console go when a Claude Managed Agents (beta) session is created with the Python SDK. `agent` takes the agent ID, and `environment_id` takes the environment ID. With `client` as the SDK client, the call below also sets a `title`:

```python
session = client.beta.sessions.create(
    agent="agent_01J8XkN5uT3vHpLqRfWdY2",
    environment_id="env_01K2mPsT7hNwR4jXuLvCqD8",
    title="My first session",
)
```

The two IDs shown are examples, to be replaced with the developer's own values from Console.